Midway through an afternoon audit of automated access to Claude, an admin at a campsite-reservation service gets a 401 and suspects that someone removed her role. Token expiry is the thing to check first.

Interactive sign-in with the `ant` CLI yields short-lived tokens. That includes the `org:admin` OAuth token that the Claude Platform Admin API requires for managing Workload Identity Federation resources. Her first step is to refresh the token by repeating the export in her administration shell:

```bash
export ANTHROPIC_AUTH_TOKEN=$(ant auth print-credentials \
  --profile admin --access-token)
```

Should requests still return 401, she reruns the same `ant auth login` command that she used originally, and then the export once more. For most sign-ins that command is `ant auth login --profile admin --admin`. If she had signed in with `--scope "org:admin"` in place of `--admin`, she repeats that form.